**Q: For the multiple-choice questions Claude asks through the Python Agent SDK, is each choice just a string?**

No, each choice is a dict. In the built-in `AskUserQuestion` tool, which asks the user clarifying questions during execution, every entry in a question's `options` list has up to three keys. `label` is the display text, 1-5 words long. `description` explains what the option means. `preview` is optional and holds content that is rendered when the option is focused. A question carries 2-4 of these options. Because `preview` may have no value, handle options with and without it.

```python
{
    "label": "Type hints",
    "description": "Annotate function signatures",
    "preview": "def add(a: int, b: int) -> int: ...",
}
```